After weeks of tuning his team's positions for buying from vendors, a contracts manager at a logistics firm needs to add positions for selling. He worries that the new round of questions will wipe out his earlier work.

In the commercial-legal plugin of Anthropic's claude-for-legal repository, the cold-start-interview skill protects it. When run as `/commercial-legal:cold-start-interview --side sales`, the skill tells Claude to leave an already populated other side untouched. The flag also works when neither side is populated: it builds the requested side, and the other stays a placeholder pointer until `--side <other>` is run.

Claude then updates the `**Active side:**` marker in the `## Playbook` section of the practice profile. The marker reads `sales` or `purchasing` if only one side was built, and `both` if both are populated after the run. For this manager it becomes `both`.